The tool search tool is a Claude Platform feature that lets Claude work with catalogs of hundreds or thousands of tools. Without it, every tool definition in a request is placed in the context window, the text that Claude reads while producing a response, before any work begins. With the tool search tool enabled on Claude 4.5 and later models, Claude discovers tools on demand: it searches the catalog that the developer supplied and loads only the definitions that it needs.